Once a project's instructions for Claude Code have grown long, topics such as code style, testing and workflow can each move into a file of their own. The project CLAUDE.md, which is the team's shared guidance file, then refers to each one by writing @ in front of its path, as in `@.claude/conventions/code-style.md`, `@.claude/conventions/testing.md` and `@.claude/conventions/workflow.md`. This is the path-to-file import syntax. It keeps the material tidy, although Claude still has to read all of it at launch.